**"Skip the slow tests": delivering an interruption during a tool run**

A person watching a coding agent built on the Claude API types "skip the slow tests" while a tool is still running. Where the application puts that sentence depends on the turn. When a server tool call in the turn still lacks its result, or the turn relied on programmatic tool calling, the sentence waits for the following user message, because the results message may hold only `tool_result` blocks. In any other turn, the application adds it to the unsent results message, as a text block placed behind the final `tool_result`.